To cooperate, each agent needs a way to write to its peers and a way to pause until a peer writes back. The Claude Cookbook's async multi-agent orchestration recipe covers these with two tools: `send_message` for sending and `wait_for_message` for waiting. Both patterns in the recipe, the fixed team and the dynamically spawned subagents, hand this pair to all of their agents. In the Python agent loop the pair is also the fallback when no tool list is passed:

```python
tools = tools or BASE_TOOLS
```

The two tools together are named `BASE_TOOLS`.